The team behind a warehouse dashboard wants Claude to produce spreadsheets on demand. A developer names Anthropic's spreadsheet package in the Messages API request but leaves the tool list empty, assuming the package runs by itself.

That package is an Agent Skill, a folder of instructions, scripts, and resources, and Skills plug into the Messages API through the code execution tool. They run inside the code execution environment, so the request must carry that tool in `tools` and use a model that supports it. The corrected Python call looks like this:

```python
client = anthropic.Anthropic()

response = client.messages.create(
    model="claude-opus-5-6",
    max_tokens=4096,
    container={
        "skills": [{"type": "anthropic", "skill_id": "xlsx", "version": "latest"}]
    },
    messages=[{"role": "user", "content": "Create a spreadsheet for tracking stock levels"}],
    tools=[{"type": "code_execution_20250825", "name": "code_execution"}],
)
```

The requirement applies equally to custom Skills that the team uploads later.